Oona maintains a booking website for a chain of yoga studios and wants Claude to catch its own errors. She assumes she must first finish some other groundwork, and she isn't sure what tooling to prepare.

The practice she wants is a feedback loop, the name Claude Academy's AI-native SDLC playbook gives to letting Claude verify its own work. It has no prerequisites, so she can begin now. It does need some infrastructure: a test suite and a build that run locally with one command each.

Because much of Oona's work is on pages that customers look at, one more piece is crucial. For UI work, Claude needs a way to see the result, either a browser tool or a screenshot utility wired in via MCP, the open standard.